**Configuring Anthropic's sample gateway for Claude Tag's connection check**

Anthropic's sample gateway for Claude Tag, at github.com/anthropics/claude-tag-wif-gateway-sample, is configured through `config.yaml`. For the connection check in the **Connect a gateway** dialog of Federated agent access to pass, add your **Control subject** to that file as a `principals` entry with this setting:

```yaml
allowed_services: []
```

The control-subject entry must carry your real organization ID. The check requires the gateway to accept a token for that subject with a 2xx status.